`OAuthException` in PHP and `WorkloadIdentityException` in C# report a failed Workload Identity Federation token exchange without the request ID. The Anthropic SDK's other error types for this failure do supply it, on the error, in the exception's response headers, or in the error's message. Those types are `WorkloadIdentityError`, `Anthropic::Credentials::WorkloadIdentityError` (Ruby), `error` (Go) and `UnexpectedStatusCodeException` (Java). All of them, C# and PHP included, give the HTTP status and the error details from the response body.